Clearing one of a Claude Tag Bundle's GitHub repository lists takes an explicit value: send null or an empty array for that list. Keeping a list as it stands takes the opposite step, which is leaving its field out of the request body. The rule holds for both `repositories`, the write-access list, and `read_only_repositories`, the read-only list, in the Claude API's beta Update Bundle Repositories endpoint. For example, the following body empties only the write-access list:

```json
{
  "repositories": null
}
```